**Q: Can my proxy read the custom headers from the Claude apps gateway and then strip or rewrite them before forwarding to Amazon Bedrock?**

Not when the upstream signs its requests with AWS SigV4, the AWS request-signing scheme. On an Amazon Bedrock or Claude Platform on AWS upstream that uses SigV4, the static headers you set under `headers:` in `gateway.yaml` are part of the signature. Your proxy can read them, but it must pass them through unchanged. The provider therefore receives them, so choose the values with that in mind.

The `headers:` option adds fixed headers to requests for one upstream and requires Claude Code v2.1.277 or later on every gateway replica.